**Deprecation of `inferenceGatewayAuthScheme: "sso"` in Claude Desktop**

`inferenceGatewayAuthScheme: "sso"` is a managed configuration spelling that Claude Desktop v2.26454.0 (2026-10-06) deprecated, with no end date set. Its replacement is `inferenceCredentialKind: "interactive"`. If `inferenceCredentialKind` is not set, v2.26454.0 and later keep reading the original spelling as `inferenceCredentialKind: "interactive"` after October 7, 2026. Releases earlier than v2.26454.0 behave differently: they stop reading the `"sso"` spelling on that date.